A support lead wants her team's handbook to be browsable as context and wants a one-line shortcut for a routine her agents repeat daily. Her developer is about to write custom tools for both. The `build-mcp-server` skill in the mcp-server-dev plugin notes that most Model Context Protocol (MCP) servers start with tools and never need the other primitives, but that knowing them prevents reinventing wheels. Resources fit the handbook: they are triggered by the host app, not by Claude, and expose docs, files or data as browsable context. Prompts fit the shortcut: the user triggers them as slash commands for canned workflows, with "/summarize-thread" as the skill's example. Details for both are in `references/resources-and-prompts.md`.